`e.headers().values("retry-after")` returns the values of the `retry-after` header as a list, where `e` is an `AnthropicServiceException` caught from an Anthropic Java SDK call. That class is the one that each exception for a Claude API error response extends. `headers()` supplies the error response's headers, and `values(...)` picks one header by name.

```java
try {
    client.messages().create(params);
} catch (AnthropicServiceException e) {
    System.out.println(e.headers().values("retry-after"));
}
```